**Glossary for project and project tag reports**

These terms apply to Usage and Cost Analytics API reports that group or filter by project or project tag. The feature is in beta under the header `analytics-usage-cost-2026-08-24`.

**Total.** The figure that a report's rows should sum to. You get it by repeating the request with its group-by values removed. A mismatch confined to the last few decimal places is rounding. For a bigger mismatch, begin by checking whether your sum included the rows that have no project or no tag value.

**`data_refreshed_at`.** A timestamp that every response carries alongside `data`. Java and PHP call it `dataRefreshedAt`, and C# and Go call it `DataRefreshedAt`, next to `Data`. When a report and its total show different timestamps, a refresh happened between the two calls, so both need to be sent again.

**Ungrouped dimension.** A field that the request didn't group by. `claude_project_id` stays `null` on all rows until you group by it, and `tags` stays `null` on all rows until you group by a tag.

**Stored tag key.** The spelling of a tag key that appears in rows. Code that looks the value up under any other spelling finds nothing, which makes every row seem to have no tag value.

**No-project row.** In a report grouped by both project and project tag, a row without a project ID. It never carries a tag value.

**Untagged project row.** In the same report, a row with a project ID and no tag value. Its usage happened while the project had no value for that tag. An upgraded project whose tags weren't copied is one example.

Both kinds of blank row are expected.